# Five mistaken beliefs about setting up the Claude API

**"I have to create an API key before anything works."** A first call needs a Claude Console account, which you create at https://platform.claude.com/, and one credential. That credential can be an API key or a sign-in through `ant`, the Claude API's command-line tool.

**"Once I run `ant auth login`, that sign-in is always what gets used."** The Anthropic SDK and the CLI use the sign-in automatically unless `ANTHROPIC_API_KEY` is set. Both read that variable on their own, so a key left in the environment blocks automatic use of the sign-in.

**"The CLI sign-in is also the right choice for my build pipeline."** It is recommended for local development. For code in CI, or on a server with an identity provider, set up Workload Identity Federation instead.

**"Homebrew is the only installer, so Linux and Windows users are left out."** Homebrew (`brew install anthropics/tap/ant`) is the macOS route, and it is one of three. A build from source with `go install` is another, and this script covers macOS, Linux and Windows Subsystem for Linux (WSL):

```bash
curl -fsSL https://platform.claude.com/install/ant.sh | sh
```

Windows users run the script inside WSL. A sign-in made there is found by code that also runs inside WSL, so keep both in the same place.

**"The Python SDK is published under the name `claude`."** The package to install is `anthropic`. A typical start puts it in a virtual environment:

```bash
python3 -m venv .venv && source .venv/bin/activate
pip install anthropic
```